Nadia's commercial cleaning firm has a bid due, a pile of job applications, supplies running low and an overflowing inbox. She also wishes someone would sum things up for her at the start of the week.

Three groups in Anthropic's Small Business plugin for Claude cover this territory. Customers & proposals has four skills: contract-review, grant-rfp-writer, proposal-builder and ticket-deflector. Operations & hiring has five: hiring-screener, inbox-manager, inventory-planner, job-post-builder and restock. Briefings has two: business-pulse and monday-brief.

Nadia can simply say "Quote this job," "Screen these applications," "Reorder," "Go through my email" or "Monday brief," and Claude picks the right skill. The plugin does not provide legal or HR advice, so she should review its outputs before use, with a qualified professional where appropriate.